A build-tools maintainer learns that one group of machines began running out of memory shortly after its base software was refreshed. She wants a fix and a way to know whether it worked.

The fictional runner-infra triage example in Anthropic's oncall-kit describes the pattern. One CI runner class hitting OOM (out of memory), with its image updated in the window, usually means the new image raised the memory floor. The step is to propose pinning the previous image and to route the issue to the image owner. The expected resolution window for an image pin is one pool-recycle, about 20 minutes. That window doubles as a test: if jobs still die on the pinned image, the image wasn't the cause, and she returns to the first checks with the scheduler ruled in.